**Briefing: Fundamental Research Labs and Shortcut**

**The company.** Fundamental Research Labs is a research lab focused on building more human-like AI. Anthropic's customer case study on the lab described it as two years old.

**The product.** Shortcut is the lab's first commercial product. It is an AI-powered spreadsheet tool built on Claude, Anthropic's AI model, and it works across Excel, Google Sheets, and a standalone web and desktop app.

**Who uses it.** According to the case study, Shortcut began as a consumer app and scaled to more than 100,000 users at more than 1,000 companies. That user base spans consumers, ad agencies, hedge funds, and management consulting firms.

**Volume.** In January 2026, the platform processed almost half a trillion tokens, the units of text that a language model reads and writes.

**Reported benefit.** Users reported saving multiple hours per day. The tasks named in the case study were financial model buildouts, data extraction, and formula auditing. The figure comes from the users' own reports, and the case study gives it as "multiple hours" without a more exact number.

**Stated ambition.** Nico Christie, co-founder of Fundamental Research Labs, put the size of the audience this way: "Excel is used by a billion or so people, spreadsheets by two billion." Christie described the product's goal in related terms: "Shortcut's mission is to give the feeling we get when using Claude to a billion spreadsheet users around the world."